**If I delete a member's plugin through the Claude Enterprise Plugins API, they keep their own copy, don't they? I only want it out of everyone else's view. Also, is there a lag?**

They lose it too. Deleting a member-owned plugin with `DELETE /v1/organizations/plugins/{plugin_id}` withdraws its shares (the access the member gave to others), and the plugin vanishes for its owner as well. For an organization-owned plugin, the installation settings that controlled who could use it are removed along with it.

As for timing, the effect is complete once the call returns. At that point no read shows the plugin, its versions, or their files, and members are no longer served it. The deletion is permanent.